# A conversation on the first day of Access Transparency

*Two engineers talk shortly after Access Transparency was enabled for their organization. The topic is its transparency log, a beta feature whose endpoints can change.*

**Do we need to request new credentials for the log?**
No. Access Transparency is offered to eligible customers, and now that it's enabled for us, Anthropic maintains the log. We read it through the Compliance API with the key and scope our Activity Feed job uses.

**I tried that key a minute ago and got `404`.**
That's expected today. The log doesn't exist until the first Access Transparency event is recorded for us after enablement. Before that moment, all of the transparency log endpoints answer `404`.

**Once it exists, does the whole Activity Feed go into it?**
It's an append-only, signed record of Access Transparency events, meaning `anthropic_access` and `cmek_preserve`. Every such event recorded after the log's creation gets appended.

**Which comes first for an event, the feed or the log?**
The log. When an event becomes eligible for the feed, its documented fields are serialized deterministically into an entry called a leaf. The leaf is appended, and the feed serves the event afterward.

**How do I match a feed event to its leaf?**
Read `transparency_log_leaf_index` on the event. It counts from zero, so a value of 0 refers to the first leaf in our log.

**So an event with that field is safely committed?**
Not on that evidence. The index only points to a position. We always verify inclusion, by proving the event is present at that position under a signed checkpoint, before we call it committed.